Two rounds are missing from a pub trivia app's weekly question pack. The developer knows that those prompts failed inside the bulk submission to Claude, because her Rust code counts failures, but a count doesn't tell her what went wrong.

Failed requests in the Message Batches API on Claude Platform arrive as `MessageBatchResult::Errored(result)`, and the details are in `result.error`. The Anthropic Rust SDK lets her convert that value with `anthropic::ErrorEvent::from(&result.error)` and call `.kind()` on it to see the kind of error:

```rust
let mut results = client.messages().batches().results(&batch.id).await?;
while let Some(line) = results.try_next().await? {
    let id = line.custom_id;
    if let MessageBatchResult::Errored(result) = line.result {
        eprintln!("[{id}] {:?}", anthropic::ErrorEvent::from(&result.error).kind());
    }
}
```

Logging `custom_id`, the identifier she set on each request, ties every error to its trivia round. Canceled and expired requests are separate outcomes and do not match `Errored`.